**CLAUDE.md, environment details and the system prompt cache**

CLAUDE.md, the file that holds a project's guidelines for Claude, has no effect on the system prompt cache in a Claude Agent SDK session. Environment details such as the working directory, platform, shell and OS version have no effect on it either. Claude Code delivers both CLAUDE.md content and these details in the conversation, so neither is part of the system prompt that gets cached.